The default workspace limit for a Claude Platform organization is 1,000. It becomes relevant for multitenant products on the Skills API, where each tenant receives its own workspace so that its custom Skills (uploaded Agent Skills) stay isolated from those of other tenants. An organization that needs a higher count for tenant isolation has to contact its account team.